A backend developer has spent years tuning his editor and shell, and he refuses to switch to a new environment just to get AI help. He also wants any assistant to work with his version control and his code hosting. Claude Code fits that demand by design. It runs in the terminal and works alongside his preferred IDE and development tools without requiring him to change his workflow. It can also extend its own capabilities by using his tools: command line tools like Git, and MCP servers like GitHub's, which connect it to outside services. He keeps his editor as it is, starts Claude Code in the terminal, and it can reach for Git and GitHub as part of its work.